**An exception that a role can't make**

At a publishing house, the organization's Claude settings block a certain connector tool for everyone. Mei, an admin, gets a request from the editorial team to use it anyway. Her idea is to create a special role for editors that allows the tool.

This won't work in Claude Enterprise. The organization-wide tool policy is the outer limit for connectors. Connector grants in custom roles can narrow access inside that policy, but they can't widen access past it, so whatever the policy disallows stays disallowed for the editors.

Mei should review the policy under Organization settings > Connectors before designing her roles. If editors are to have the tool, the organization-wide policy has to permit it first, and role grants can then narrow access for other teams.